The standard image tier, used by Claude Haiku 4.5 and earlier Haiku models, downscales images above 1,568 pixels on the long edge or 1,568 visual tokens. Claude Haiku 5.5 does not use it. It uses the high-resolution tier, whose downscaling thresholds are 2,576 pixels on the long edge or 4,784 visual tokens. Large images can therefore cost more after a migration: one measuring 2,000 by 1,500 pixels takes about 2.5 times as many visual tokens on Claude Haiku 5.5 as on Claude Haiku 4.5.